Food-truck owners upload daily sales to an app where Claude runs scripts in a sandbox. The developer plans three subscription tiers and wants to know which model IDs each could use. Among the Opus, Sonnet and Haiku families, these support the Claude API's code execution tool:

- Opus: `claude-opus-5-6`, `claude-opus-5-5`, `claude-opus-5`, `claude-opus-4-8`, `claude-opus-4-7`, `claude-opus-4-6`, `claude-opus-4-5-20251101`
- Sonnet: `claude-sonnet-5-6`, `claude-sonnet-5-5`, `claude-sonnet-5`, `claude-sonnet-4-6`
- Haiku: `claude-haiku-5-5`, `claude-haiku-4-5-20251001`

All of them accept the three current tool versions, `code_execution_20250825`, `code_execution_20260120` and `code_execution_20260521`, so the tiers can share one tool type. Claude Haiku 4.5 carries a caveat: it lacks REPL state persistence and programmatic tool calling (sandbox code calling the request's other tools), so the two newer versions behave like `code_execution_20250825` there.